**Q: I came to a bank from a startup where we shipped quickly and iterated. Can't we treat an AI agent rollout the same way and skip the long timeline talk?**

Anthropic's financial services guide to building autonomous AI agents says finance works differently. Unlike industries where teams can deploy and iterate quickly, financial institutions must navigate regulatory approvals, risk assessments and stakeholder alignment at each stage. The guide therefore calls realistic implementation timelines critical for success. It lists three benefits of setting appropriate expectations upfront: doing so helps secure executive buy-in, helps allocate sufficient resources, and helps avoid the perception of failure when deployments take longer than anticipated.